**People in our leads channel keep arguing about whether the campaign's leads are going anywhere. Can Claude Tag check the actual data?**

It can, when the Slack channel has a go-to-market connection such as HubSpot or Salesforce. A lead is a prospect record in the CRM, created when someone responds to a campaign, and Claude can answer against those records:

```text
@Claude which leads from last month's webinar campaign still have no owner, and how long has each been waiting?
```

The waiting time tells you which lead to chase first. To find where leads got stuck, ask:

```text
@Claude compare the leads the June campaign created against the ones that reached a queue, and post which ones stalled and at what stage.
```

The reply lists the stalled records and the stage where each stopped.